**Claude Sonnet 4.6 and Claude Sonnet 5 side by side**

Some behavior carries over between these two models on the Claude API and some does not. The table uses two terms: *effort* is the parameter that trades intelligence against token spend, and *adaptive thinking* is the thinking mode that Claude Sonnet 5 runs by default.

| Topic | Claude Sonnet 4.6 | Claude Sonnet 5 |
|---|---|---|
| Request with no `thinking` field | Runs without thinking | Runs with adaptive thinking |
| Default effort | `high` | `high` |
| Roughly comparable intelligence | `high` | `medium` |
| Roughly comparable intelligence | `max` | `high` |
| Tokens for the same text | Baseline | Approximately 30 percent more |

**What stays put.** Prompts written for Claude Sonnet 4.6 perform well on Claude Sonnet 5 with no rewrite, and the newer model is particularly strong at coding and agentic tasks.

**What the first row implies.** `max_tokens` is a hard ceiling on thinking and response text combined, so a workload that never used to think should have its limit revisited. Thinking can be switched off completely on Claude Sonnet 5:

```text
thinking: {type: "disabled"}
```

The recommended experiment for such workloads, though, is to leave thinking on and lower the effort. The remaining form, `thinking: {type: "enabled", budget_tokens: N}`, is rejected by Claude Sonnet 5 with a 400 error.

**What the middle rows imply.** A shared default name is not a shared capability level, and the pairings are only a rough migration guide.

**What the last row implies.** Claude Sonnet 5 has a new tokenizer, and the real increase varies with content and workload shape. An answer that fit under a limit tuned for Claude Sonnet 4.6 might now be cut off.